**Q: New to this. What does the Claude API's preserved-thinking check actually look at? Only the messages?**

It looks at more than the messages. The check compares three parts of a request: the top-level `system` prompt, the `tools` array and the `messages` array. A replayed `thinking` block stays valid only if what came before it still matches. The check runs only on models with preserved thinking, such as Claude Fable 5.2, Claude Mythos 5.1 or Claude Haiku 5.5, so first confirm which model your code calls. When auditing an integration, trace every code path that touches any of those three parts between two requests of the same conversation. Reviewing just the function that appends messages would miss a re-rendered system prompt or a tool list that changes.